`claude_code.hook` is a span in Claude Code's OpenTelemetry traces (beta) that describes a run of hooks. It holds `hook_event`, the event type such as `PreToolUse`; `hook_name`, the full name such as `PreToolUse:Write`; `num_hooks`, the number of matching hook commands executed; and `duration_ms`, the wall-clock time of all matching hooks. The span is emitted only under detailed beta tracing, which needs both `ENABLE_BETA_TRACING_DETAILED=1` and `BETA_TRACING_ENDPOINT`, a pair that also changes where logs and traces go. Interactive CLI sessions additionally require an allowlisted organization, while Agent SDK and non-interactive `-p` sessions don't. Use this mode only for debugging, not in production.